`AudioRawData` carries PCM audio samples, 16-bit signed, in the Zoom Video SDK for Windows. The Zoom plugin's Windows API reference describes four methods, one returning the samples and three describing them:

| Method | Returns | Purpose |
|---|---|---|
| `GetBuffer()` | `char*` | PCM sample buffer |
| `GetBufferLen()` | `unsigned int` | Buffer size (bytes) |
| `GetSampleRate()` | `unsigned int` | Sample rate (Hz) |
| `GetChannelNum()` | `unsigned int` | 1=mono, 2=stereo |